**Q: Here's my worry about tagging Cowork projects in Claude Desktop: half the team will skip the tag, and the rest will spell the same client name three different ways. Do admins get any control over that?**

Admins get two controls. You can set a list of values for people to pick from, and you can require a tag before someone creates a Cowork project. For a client tag, that means you could offer a list of client names and have people fill in the tag before the project is created. Both controls belong to Cowork usage tags, the project labels used to break down usage, which Anthropic announced on December 8, 2026 as a beta for organizations running Claude Desktop on a third-party cloud.